**`HEADER_MISMATCH` in MCP 2026-07-28**

`HEADER_MISMATCH` is the name of error code `-32020` in version 2026-07-28 of the Model Context Protocol (MCP), and `HeaderMismatchError` is the response that carries it. A server returns it when rejecting a request because the HTTP header values do not match the corresponding values in the request body, or because required headers are missing or malformed. For HTTP, the response status code MUST be `400 Bad Request`.